Three requests land on the desk of an engineering lead at a fitness-tracking company. A developer wants to hand a tedious refactor to Claude. The data team wants an agent inside a process on its own servers. The marketing team wants an agent too, but has nobody to run infrastructure for it.

Each request maps to one of Anthropic's higher-level agent products, all of which provide the agent loop, tool execution and runtime. Claude Code is an agentic coding tool for delegating coding tasks to Claude, so it takes the refactor. The Claude Agent SDK builds agents that run in a process you operate, which matches the data team's plan. Claude Managed Agents runs agents in Anthropic's managed infrastructure, which suits marketing. Between the last two, the deciding question is who operates the place where the agent runs.